**Out of curiosity, does the Operations plugin's compliance skill say anything about card payments? I can never remember what that standard is called.**

The standard is PCI DSS, and the compliance-tracking skill includes it. According to the skill, which is part of the Operations plugin in Anthropic's anthropics/knowledge-work-plugins repository, PCI DSS focuses on payment card data. Its key requirements are given as encryption, access control and vulnerability management. PCI DSS is the last of five entries in the skill's table of common frameworks, following SOC 2, ISO 27001, GDPR and HIPAA.